**Q: Honestly, I'm not sure whether we count as a controller or a processor. Can I skip that in the privacy-legal plugin's setup interview?**

The cold-start-interview skill in Anthropic's claude-for-legal privacy-legal plugin tells Claude not to let you skip it. If you are unsure, Claude is to walk through the question with you using this test: "When your customer's user data comes into your system, whose privacy policy governs it — yours or the customer's?" The skill treats the distinction as basic because, in its words, a B2B SaaS processor has almost nothing in common with a consumer app controller. The practice profile that the interview writes also keeps separate data processing agreement positions for each role.